A person in a Claude Desktop Code session who wants background agents to quit using their apps has had a control for it since v19.9903.1 (2026-12-10). While the agents are working in those apps, a button added in that release is visible. The control is Stop, which that version changed so that it ends the agents' app use too.